A hiring manager in engineering has left a comment on a shared first-week plan, asking for the Tuesday sessions to be reordered. The HR coordinator who owns the plan could rewrite the schedule by hand but would rather have Claude do it.

Because the plan is a document in Claude Docs, where a team shares and edits directly in Claude, the request can be made from the comment itself. The coordinator replies to the manager's comment, describes the change, and makes sure Send to Claude is checked. Claude can then make the edit in the doc. The manager was able to comment because the coordinator had clicked Share, added the manager, and granted edit access; other people can't open a doc until it is shared with them.